**I assumed the lbo-model skill checks that interest is calculated on the ending debt balance. Is that right?**

No. The checklist in Anthropic's lbo-model skill, which ships in the model-builder plugin of the financial-services repository, verifies that interest is calculated on the appropriate balance, and it says this is typically the beginning balance.

That is one of five checks for debt/financing schedules, which apply when the LBO (leveraged buyout) model has such schedules. The other four: beginning balances tie to sources or to the prior period; paydowns respect both cash availability and priority among tranches (the separate layers of debt); ending balances cannot be negative; and totals sum the tranches correctly.